To have Claude pull an answer out of Confluence, Notion or Google Drive from within Slack, the channel first needs access to that source. In Claude Tag, that access comes from a connection in the "Knowledge and docs" category, and searching those sources is not possible without it. Questions that the channel's own history can settle are different, since Claude Tag handles them even when nothing is connected.